The owner of a print shop chain keeps asking where the number came from. His developer had quoted a total for testing the Claude-powered quote-request reader with no working shown.

The Claude API skill's eval-building workflow shows the math. A full run costs `N cases × R reps × $C`, where reps are repetitions and $C is the per-case cost: median input and output tokens from a pilot (a trial run of M cases) at the model's $/MTok prices. The estimate takes this form:

```
Pilot: M cases, median ~Xin / ~Xout tokens (range Xlo-Xhi).
At <model> prices ($A/MTok in, $B/MTok out): ~$C/case (range $Clo-$Chi).
Full run = N cases × R reps × $C ~ $Y (range $Ylo-$Yhi), ~Z minutes.
```

Each assumption is now open to inspection. Cache writes and reads are priced into $C too.